**A 403 reading "not permitted for this session type" in Claude Tag**

When Claude reports a `403` with the text "repository_dispatch is not permitted for this session type.", the error says nothing about whether the repository is granted to the channel. It means Claude tried a GitHub Actions operation outside the fixed permissions of the Claude GitHub App, the identity Claude Tag uses on GitHub in channels. A custom connector for `api.github.com` with your own token won't lift it. The refused operation is sending a `repository_dispatch` event.